**Q: Everyone says Claude Code prompts must be super specific. Am I doing it wrong if I just open a file and ask something loose?**

No, provided you're exploring. When you have no particular fix in mind, an open-ended prompt to Claude Code is completely fine:

```text
what would you improve in this file?
```

The trade-off is that you'll correct Claude a bit more as the conversation goes on.

The advice about specificity applies when you're fixing something in particular. In that case, naming the file, describing the symptom and saying what "fixed" looks like usually saves a round of corrections. Pick the style by what you're doing: a loose question to look around, and a detailed request once you know which problem you want solved.